The environment key is the credential that polling workers hold in self-hosted Claude Managed Agents. A worker is an `ant beta:worker` command or an SDK worker, and it takes work from your server and runs the agent's shell and file tools in your sandboxes. The key covers a single environment: it authenticates that environment's work queue and that environment's sessions.